**`has_more` and `next_page` in Get Cost Over Time**

`has_more` tells a caller of `GET /v1/organizations/analytics/cost_report`, the Claude API's legacy Claude Enterprise report, whether another page exists. When it is `true`, the opaque `next_page` cursor goes into the `page` parameter and every other parameter stays the same. Here `NEXT_PAGE` holds that cursor:

```bash
curl -G https://api.anthropic.com/v1/organizations/analytics/cost_report \
    -H "Authorization: Bearer $ANTHROPIC_API_KEY" \
    -d 'starting_at=2026-09-01T00:00:00Z' \
    -d "page=$NEXT_PAGE"
```

A cursor can expire once the underlying data refreshes. The request then returns HTTP 410, and paging starts over from the first page. The key needs `read:analytics`; new integrations should use `GET /v1/organizations/analytics/cost`.